**Which Claude model suits a pipeline that sorts thousands of support tickets quickly?**

*I need to tag incoming tickets by category and send each one to the right queue. Volume is high and the response has to come back fast. Is there a Claude model meant for this?*

Claude Haiku 5.5 is designed for that kind of job. Anthropic released it on October 7, 2026, for high-volume work where latency matters. Tagging tickets is classification and sending them to queues is routing, and both are among its intended uses. It also targets extraction, such as pulling fields out of text, and subagent tasks, where it handles a piece of work within a larger agent system. On the Claude API, select it with the model ID `claude-haiku-5-5`.